At a mid-sized insurance broker, Wei groups retired MCP tunnels by team in a monthly report. A few rows show no owner at all, and a manager asks whether those tunnels were shifted from one team's area to another's.

The `workspace_id` field settles both points. It is part of the `BetaOrganizationTunnel` object returned by the Claude Admin API's beta Archive Tunnel endpoint, and it gives the ID of the Workspace that the tunnel belongs to, for example `wrkspc_01AbCdEfGhJkLmNpQrStUvWx`. For a tunnel in the default Workspace the value may be `null`, which accounts for Wei's blank rows.

A transfer is ruled out, since a tunnel never moves to another Workspace. Wei can file `null` rows under the default Workspace. The endpoint is deprecated; `/v1/tunnels` on the Claude API supersedes it.